**Can a Zoom Video SDK web app tell when hardware is plugged in mid-call, or when the link is getting poor?**

Both situations have an event in the Zoom Video SDK for Web. `device-change` fires when a device is added or removed, and `network-quality-change` fires when network quality changes. The event-handling guide in the partner-built Zoom plugin refreshes the camera, microphone and speaker lists on the first. For the second, the payload has `userId`, a `type` of `'uplink'` or `'downlink'`, and a `level` from 0 to 5, where 0 is unknown, 1 is bad and 5 is excellent.

```javascript
client.on('device-change', () => {
  updateMicList(stream.getMicList());
});

client.on('network-quality-change', (payload) => {
  const { userId, type, level } = payload;
  if (level <= 2) showNetworkWarning(userId, type);
});
```